Dev, a systems analyst supporting an accounting department, has to write down exactly which operations a chat assistant can call for claims, sign-offs and company cards. The Payhawk plugin for Claude names its tools on its marketplace listing. Going by their names, those that concern expenses, approvals and cards include:

```
create_expense
get_expense
get_expense_report
get_expense_category
get_expense_approval_status
approve_or_return
complete_expense_review
confirm_expense_subscription
add_comment
create_card_request
get_card_request
get_card
```

Three of the names refer to cards: `create_card_request`, `get_card_request` and `get_card`. Dev also notes Payhawk's statement that writes are limited to what the user could already do in the Payhawk app and that sensitive actions ask for confirmation before they run.